**Q: My subagent gets everything it needs from the prompt it's handed, so our CLAUDE.md files are just noise for it. Can I skip them for that one agent in the TypeScript Agent SDK?**

Yes, and that is the case `omitClaudeMd` is meant for: agents that take all they need from the Agent tool prompt. Set the boolean on the `AgentDefinition` (v0.3.271 or later), and the user, project and local CLAUDE.md files stay out of the agent's initial context.

```typescript
const formatter = {
  description: "Use this agent to reformat a given snippet",
  prompt: "You reformat the code you are given.",
  omitClaudeMd: true
};
```

There are two limits. Managed policy files load regardless, and the field is ignored if the agent runs as the main thread agent.